While placing Zoom's phone interface inside a customer records page, a front-end developer called Ola decides he would rather set the address of the embedded frame through configuration. He asks a teammate whether a standard setting exists for that.

One does. Zoom Phone Smart Embed loads in an iframe, a frame that shows one web page inside another, and the Zoom plugin for Claude lists `ZOOM_PHONE_SMART_EMBED_URL` among its standard `.env` keys for Zoom Phone. The variable is an override for the Smart Embed iframe URL.

It is optional, so Ola sets it only because he wants to override that URL. The value does not come from the app credentials in Zoom Marketplace. The plugin's reference points to the Zoom Phone Smart Embed docs, where the URL is an `applications.zoom.us` path. Ola copies it from there into his file:

```
ZOOM_PHONE_SMART_EMBED_URL=
```